v0 is the Vercel tool that produces a working Next.js web app from a starting input. Vercel's Claude Marketplace listing names three accepted inputs: a prompt, a screenshot, or a Figma file. After v0 has generated the app, the user can continue building it with either v0 or Claude.